**One set of `tools` entries for two platforms**

An application that calls Claude Sonnet 5 through both the Claude API and Google Cloud did not need separate tool definitions for desktop or browser control, since the `tools` entries were identical on the two platforms. That also held for Claude Opus 5, Claude Opus 4.8, Claude Fable 5, and Claude Mythos 5. Availability came one day apart: August 19, 2026 on the Claude API and August 20, 2026 on Google Cloud. The toolsets involved were `browser_toolset_20260801` for browser use and `computer_toolset_20260801` for computer use.